Connector widgets and artifact cards in a Claude Code session do not hide their underlying data from people who open a share link. Recipients can read tool inputs and results, including the ones behind those widgets and cards. Some items, such as the findings list from `/code-review`, show only as a card even in the **Verbose** view that expands tool calls. The sharer should assume the tool input and result behind such a card are readable by recipients.